**Q: Do the Entra ID settings for Claude Desktop on 3P with Microsoft Foundry have to go out via MDM? A colleague tried a bootstrap server and some users got an approval popup.**

MDM is one of three options. `inferenceFoundryTenantId`, `inferenceFoundryClientId` and `inferenceFoundryAuthFlow` can come from the Enterprise Admin Console, an MDM profile, or a bootstrap server (the server at `bootstrapUrl` that delivers configuration values). The popup is expected: `inferenceFoundryResource`, `inferenceFoundryTenantId` and `inferenceFoundryClientId` require user consent when a bootstrap server delivers them. Whether the one-time dialog appears depends on how `bootstrapUrl` reached the device. By default, approval is skipped if machine-scoped device management set that address, and `trustBootstrapDelivery` overrides the default. Values set in MDM or the Enterprise Admin Console need no approval.